A developer at an architecture firm needs one older claude.ai project labeled with a building code name. It has had no spend or chat activity for months, so it is absent from the spend export and the usage data he pulled, and the firm hasn't turned on the Compliance API.

The project is a classic project, and the project tag endpoints (beta) need its ID. The usual sources are **Export CSV** on the spend by project or tag page, the Claude Enterprise Analytics API, and List projects in the Compliance API. The first two depend on spend or activity in the period, and the third needs the Compliance API turned on.

When a classic project's ID can't be obtained, someone who can edit the project can tag it in claude.ai. He asks the architect who edits that project to add the tag there, with no API request involved.